Before the agent in riv2025-long-horizon-coding-agent-demo (an archived Anthropic demo repository) may record a frontend test as passing in `tests.json`, it has to look at evidence of the run. Running Playwright produces that evidence as `screenshots/test-id.png` and `screenshots/test-id-console.txt`, and reading just one of them is not enough, since both must go through `Read`. The check that holds the agent to this order lives in `src/security.py` and is named `_validate_test_result_modification()`.